Homeowners plan kitchen remodels with a chat assistant, going back and forth on cabinets, tile, and lighting for fifty messages or more. On Claude Haiku 5.5, the input token count late in these chats is far larger than the visible messages suggest, even allowing for the newer tokenizer. The developer wants to shed the old reasoning about cabinet choices settled long ago.

The extra weight is thinking blocks, the reasoning portions of earlier replies. Claude Haiku 5.5 retains them from every earlier assistant turn, and they count as input tokens. Claude Haiku 4.5 retained only the latest turn's blocks, so its chats never accumulated them this way. Thinking block clearing is the feature for removing the older blocks. Home-made edits to the history carry a risk: on Claude Haiku 5.5, changing earlier turns invalidates thinking blocks.